**Security practices for Claude Code jobs in GitLab CI/CD**

Claude Code for GitLab CI/CD, a beta integration, runs in your GitLab runners and returns its work through merge requests (MRs). Its security guidance covers both the job and the output. Limit the permissions the job has, and limit its network egress, meaning its outbound traffic. Review Claude's MRs as you would review those of any other contributor.